Teams using Enterprise Frontier Safeguards (beta) can report their findings on a Safety Case without calling the Safety Cases API, by writing JSON to their Case bucket. For case `rvc_01Hq3Zt8KpWv5NcR2yLbXs7D`, the Amazon S3 object is `review-responses/rvc_01Hq3Zt8KpWv5NcR2yLbXs7D.json`, and its `case_id` field repeats that `rvc_` ID. Google Cloud Storage buckets put the organization's folder first, giving `<organization ID>/review-responses/<case_id>.json`. The object written there is called the response file.